**Prompt review: "Just tell me which one"**

A postdoc sent Claude this prompt about two sequencing methods:

```
Should I use method A or method B? Just tell me which one.
```

Here is a review against lesson 19 of the Claude Academy course AI Fluency for Scientists (beta), titled "Use AI to model decisions, not to decide."

**Problem 1: the prompt asks the AI to make the decision.** The lesson teaches using AI to model a choice. That still puts the AI to work, and it leaves you in control of the outcome.

**Problem 2: the prompt asks for nothing to inspect.** Request a decision model instead. The course uses that term for a table showing the criteria for the choice, a weight for each criterion that says how much it counts, and a score for every option.

**Problem 3: no assumptions are requested.** A decision model depends on assumptions, and you need to know what they are and what would make them wrong. Once the table exists, send the course's follow-up in the same chat:

```
Prepare a short briefing to help me make this decision. Include the assumptions your model relies on, and the circumstances that, if true, would undermine those assumptions.
```

**After the revision.** The table and the briefing inform the postdoc's choice between the two methods, and the postdoc makes the final call.

Lesson 19 takes 5 minutes. That is typical of the course, whose lessons last 2 to 7 minutes each and are mostly hands-on exercises in Claude.